**Q: Our deny statement already has an `aws:PrincipalAccount` list for other vendors. Do I add another line for Anthropic?**

No, add `804820989669` to the existing list. That ID is the AWS account from which Anthropic assumes your IAM roles for customer-owned storage in Enterprise Frontier Safeguards (EFS, in beta). When the resource control policy's Deny statement for outside principals has no such list, the line goes beside the organization ID:

```json
"StringNotEqualsIfExists": {
  "aws:PrincipalOrgID": "o-exampleorgid",
  "aws:PrincipalAccount": "804820989669"
}
```

The exception is broad: it exempts every principal in Anthropic's account, for every action and resource that the statement covers. A narrower exception should be enough, but Anthropic has seen the Claude Console's **Test setup** pass only with the account-wide one.